A fitness company's phone app opens the company's own web login page, where members can pick their Claude account. The developer needs to get the result back into the app.

With Sign in with Claude (beta), such a page must serve as the app's OAuth server, following [RFC 8252](https://www.rfc-editor.org/rfc/rfc8252):

1. The app sends a `state` value and a code challenge of its own.
2. The page gives the app nothing but a single-use code, delivered only by redirecting to a registered URI that the app receives on the device. That URI must match exactly; only a local URI's port is exempt.
3. On return, the app checks `state` and redeems the code with its verifier.

Should an HTTPS URI open in a browser in place of the app, its server discards the code and redirects to an error page.